A wedding videographer has six short clips stored in her MegaScenes library: the ceremony, the speeches, the first dance and three shots of guests. The couple wants one file that plays from start to finish, and the speeches clip runs long at both ends.

Video Merger, a plugin listed in the Claude marketplace, handles this case. It joins 2 to 10 videos into one MP4 file, so her six clips fall within its range. The videos must already be in the user's MegaScenes library, which hers are. The user chooses the order, so she can put the ceremony first and the first dance last. Each video can optionally be trimmed, which lets her shorten the speeches clip and leave the other five at full length. A set of eleven clips would exceed the plugin's limit of 10 videos for one merge.